The Atlan plugin for Claude Code provides 15 MCP tools, meaning tools powered by the Atlan MCP server, for discovering, exploring, governing and managing the assets in a user's Atlan data catalog. Not all of them are active from the start. Of the 15, 12 are enabled by default, and the remaining 3 are available only via feature flags.